**We started swapping the CA on one MCP tunnel cluster (Claude Enterprise) and haven't finished. Now a different install is being removed. Is the printed fingerprint enough for my records?**

It isn't enough for the cluster that is mid-swap. When an install is partway through replacing its certificate authority (CA), record the old CA's fingerprint, taken from your own records, along with any new fingerprint that the print command outputs. Two further situations add an entry: a CA that is still served after a return to the old CA, and a CA still served by an install whose command prints nothing. Completeness matters because a later step revokes the departing install's unused CAs, and revoking one that an install still uses makes requests on that install fail immediately.